**When your file library uses different parameter names**

Suppose an existing file-writing function takes an argument called `contents`, while Claude's `create` command sends `file_text`. The translation belongs in your own handler code, because the field that Claude sends can't be renamed. Its definition lives inside Claude's model, out of the developer's reach, unlike other tools where the developer supplies the input schema. This fixed, built-in schema is a property of the Claude API text editor tool, `str_replace_based_edit_tool`.